An answer key ships with Anthropic's workshop on Claude Managed Agents in a folder named `solutions/`, and the coding agent is forbidden to open it. Its references are the comments on the stub functions and the installed `anthropic` package. Edits belong in `agent.py`; the optional-change files, such as the prompts, may be modified only on the learner's request, while `provided.py`, `state.py`, `check.py` and `cleanup.py` stay as they are. These limits are written in the AGENTS.md of "Ship Your First Managed Agent".